Choose a roster agent's permitted hosts from within the set its coordinator already permits when building a multiagent Claude Managed Agents session. If the coordinator's `web_fetch` allows only `arxiv.org` and the roster agent it calls allows only `docs.example.com`, the two `allowed_domains` lists do not overlap. The web tool is not removed in that case. It remains present, the model learns of the condition from the tool description, and all calls end in the error `url_not_allowed`.